**I figured Anthropic's review role updates its summary and notice files in place in the customer's S3 bucket. Is that how it works?**

No, its writes there can only create new objects. The Enterprise Frontier Safeguards (EFS) Amazon S3 Terraform file for a customer-held bucket covers `review-summaries/*` and `review-notices/*` with the statement `ReviewCreatesSummariesAndNotices`, which allows `s3:PutObject` under this condition:

```hcl
Condition = {
  StringEquals = {
    "s3:x-amz-server-side-encryption"                = "aws:kms"
    "s3:x-amz-server-side-encryption-aws-kms-key-id" = aws_kms_key.retention.arn
  }
  Null            = { "s3:if-none-match" = "false" }
  StringNotEquals = { "aws:SourceIdentity" = "anthropic-efs-review-removal" }
}
```

An upload has to request `aws:kms` encryption and supply the ARN of the bucket's KMS key. It must also include `If-None-Match`, the header that makes S3 reject a write to a name that is already taken.